The `AuditEvent` log category determines whether Anthropic's use of your key gets recorded when Azure Key Vault backs Claude's customer-managed encryption keys (CMEK). The vault needs a diagnostic setting for that category. With no such setting, the operations Anthropic performs with the key leave no audit trail. Treat it as a prerequisite on the Azure side, in place before setup begins, whether the key will serve Claude Platform or Claude Enterprise.